**Unauthenticated MCP traffic after someone archived a vault**

An MCP server operator might notice an agent's live sessions arriving with no credential, or with a different one, soon after a teammate archived a vault. In self-hosted Claude Managed Agents, that is the expected result of removing a `wag` credential, the credential type for workload authorization grants (beta). Deletion has the same effect as archiving, and removing the whole vault has the same effect as removing only the credential. When the goal is to end an agent's access to that MCP server, keep the `wag` credential and its vault in place.